**A document to file, and the reason the same errors return**

Helen does the accounts for a community theater. Claude has just finished reconciling January's bank statement in Cowork, a workspace in Claude. She has two loose ends: nothing tidy to put in the January records, and a suspicion that she fixes the same kinds of mistakes every month.

Both are follow-up prompts in the same Cowork conversation. For a formal reconciliation report, suitable for her records or for an auditor, she asks: "Create a reconciliation summary document I can save for my January records."

For the repeating mistakes, she asks Claude to analyze the adjustments: "Which expense categories needed the most adjustments? Are there patterns I should address in how I record transactions?" That analysis identifies recurring issues in how transactions are recorded, so Helen can fix the root cause.